The `user` role's default access is what scheduled runs receive on self-hosted Claude Managed Agents when the scheduled deployment (an agent run at set times) was created with a person's sign-in. The runs act as that person, but an administrator's extra rights don't carry over: an administrator's runs get the same `user` defaults. If the runs depend on a subagent, skill, or memory store that belongs to someone else, creation still succeeds and the deployment is saved, yet the server refuses every run.